**How does a hillclimb eval report know which direction is an improvement when it colours the change between variants?**

It reads `better` on each `Metric` in `state.json` (schema `hillclimb/v2`). The field accepts `"higher"` or `"lower"`, and it drives the colouring of deltas, the score differences shown in `report.html`. Leaving it out means `"higher"`, which suits metrics such as accuracy. A metric where smaller numbers are preferable needs `"lower"` stated explicitly, or it will be coloured as though increases were wins.

```json
[
  { "id": "accuracy", "kind": "binary" },
  { "id": "verbosity", "kind": "float", "better": "lower" }
]
```

In this pair, `accuracy` relies on the default and `verbosity` reverses it.